**Does `user.interrupt` always close out the running outcome in Claude Managed Agents? I sent one to a session that had paused at its budget and no event came back.**

You hit the one exception. Normally, in Managed Agents (beta), a `user.interrupt` that arrives while an outcome (a task graded against a rubric) is active produces a `span.outcome_evaluation_end` event with `result: "interrupted"`. That holds whether the grader was midway through scoring or had not begun at all. If it had not begun, `outcome_evaluation_start_id` on the event is an empty string.

A session paused at its session budget (`budget_reached`) behaves differently: the interrupt is accepted and then ignored, and the outcome stays active. Code that waits for an `interrupted` result after sending an interrupt should account for that state.